**Good assertions for Agent Skill evals**

A good assertion, meaning a verifiable statement about an Agent Skill's output that an eval grades as PASS or FAIL, is one that a grader can settle by looking at the result. Three examples show the qualities to aim for:

- `"The output file is valid JSON"` is programmatically verifiable.
- `"The bar chart has labeled axes"` is specific and observable.
- `"The report includes at least 3 recommendations"` is countable.